`web_search_20260209` and later versions of the web search tool list code execution in their `AllowedCallers` by default. That default matters to Anthropic Go SDK code: whenever another tool in the request names code execution as an allowed caller, the output can arrive as a `CodeExecutionToolResultBlock` rather than a `BashCodeExecutionToolResultBlock`. A type switch should cover both.

```go
switch b := block.AsAny().(type) {
case anthropic.BashCodeExecutionToolResultBlock:
    fmt.Println("bash result type:", b.Content.Type)
case anthropic.CodeExecutionToolResultBlock:
    fmt.Println("code result type:", b.Content.Type)
}
```